# Decision Guide: Joining Meetings Outside Your Zoom Account from the Web SDK

This guide follows the Meeting SDK Web error reference in the Zoom plugin, which is published in Anthropic's knowledge-work-plugins repository. It covers what an app built on the Zoom Meeting SDK for Web needs before it joins a meeting.

**Is the meeting in your own account?** If so, no token is needed.

**Is the meeting external, and is a bot joining?** Use an App Privilege Token, known as an OBF token.

**Is the meeting external, and is a user joining?** Supply that user's ZAK token. An app that joins a meeting outside its account without authorization, or provides neither token, receives error 4012, anonymous join not allowed.

**Which dates apply?** The reference says that from February 7, 2026, any OBF token that is provided must be valid, meaning neither expired nor malformed. From March 2, 2026, joining an external meeting requires a valid OBF or ZAK token.

**Is the app published on the Zoom Marketplace?** An unpublished app that tries to join meetings outside its account receives error 4011, cross-account join blocked. There are three ways out: publish the app on the Zoom Marketplace, join only meetings within your account, or use an OBF token for authorization.

**Did the join fail with 6603?** That code, `BLOCKED_BY_HOST_ADMIN`, means the meeting host's admin has blocked your SDK Key. The listed solution is to contact the host's admin and ask for the key to be whitelisted.